Dev, a data engineer, asks Claude Code to fix a failing pipeline, which means dozens of shell commands and a few downloads. He clicks through the approval prompts almost without reading them. He wants the interruptions gone but still wants something to check that each command matches what he asked for.

Auto mode fits. With Claude Code's `permissions.defaultMode` set to `"auto"`, new sessions run without routine prompts. Before actions such as shell commands and network requests run, a background classifier checks that they align with his request.

The value `auto` doesn't take effect from project or local settings, so Dev puts it in his user file, `~/.claude/settings.json`:

```json
{
  "permissions": {
    "defaultMode": "auto"
  }
}
```

Permission rules layer on top of every mode, so any `deny` rules he has written keep blocking calls in auto mode as well.